**A cleanup job can strip a mandatory tag**

Nothing in the Claude Admin API's beta project tag responses marks a tag key as required, and the API lets a key with the project tag scopes remove such a value. A cleanup job could therefore leave a project without a tag that someone in claude.ai could only have changed, never removed. The tags concerned belong to tag keys that the organization requires on newly created projects.